`.auth(...)` on the Bedrock client builder in Anthropic's Rust SDK sets how the client authenticates, and passing `bedrock::Auth::ApiKey("your-bearer-token".into())` selects an Amazon Bedrock bearer token. The builder is `bedrock::ClientBuilder::from_env()`, from `anthropic::platforms::bedrock`, and it also takes `.region("us-west-2")`. Models numbered 4.6 or lower, `us.anthropic.claude-opus-4-6-v1` among them, additionally require the `anthropic-version` default header shown here.

```rust
use anthropic::platforms::bedrock;

let client = bedrock::ClientBuilder::from_env()
    .auth(bedrock::Auth::ApiKey("your-bearer-token".into()))
    .region("us-west-2")
    // Required for models numbered 4.6 or lower
    .default_header("anthropic-version", "bedrock-2023-05-31")
    .build()?;
```